A podcast editor has an hour-long interview sitting in cloud storage and needs to cut out a few stumbles. To do that cleanly, she wants a transcript showing when each word was spoken.

The Speko plugin for Claude handles this from a link. With Speko connected, she pastes the link to the recording and asks Claude to transcribe it with word timestamps, meaning a time marker attached to each word. Speko's marketplace listing gives two sample prompts for this job: "Transcribe this Dropbox recording with word timestamps" and "Transcribe this Drive recording and give me word timestamps." Since her file lives on Drive, she pastes its link and uses the second wording, then works from the timed transcript in her editing session.